**The no-preamble rule in the chunk-summarization prompt**

The chunk-summarization prompt of the Claude Cookbook retrieval augmented generation (RAG) guide, published July 2, 2024, forbids preamble, meaning introductory wording placed before the actual content. It names two prohibited examples and tells the model, `claude-haiku-5-5`, to begin immediately with the concise summary of the document chunk:

```
Avoid using any preamble whatsoever in your response. Statements such as 'here is the summary' or 'the summary is as follows' are prohibited. You should get straight into the summary itself and be concise. Every word matters.
```